**Q: If I run one of Kepler's skills twice on the same input, should I expect the same result both times?**

Yes. Kepler, the company behind the research platform Kepler Finance, made its skills idempotent by design: the same input will always generate the same output. The skills are recurring and customizable, cover the most common workflows in Kepler's pipeline, and coordinate between its deterministic and nondeterministic stages. Anthropic's April 30, 2026 article gives two examples. One is enterprise value calculation across complex capital structures, handling preferred shares, convertibles and minority interests. The other is segment revenue waterfall reconciliation across reporting period changes.